**Fixing `421`, `Invalid Host`, and `Invalid Origin` responses**

A `403` from an MCP server that handles Claude file transfers (an experimental feature) points to different settings depending on its message. With `Invalid Origin`, a browser-based client is being turned away: in TypeScript, put the client's host name in `originValidation`, and in Python, put its origin in `allowed_origins`. With `Invalid Host`, or when the status is `421`, your own host name is the thing to list. It goes in `hostHeaderValidation` for TypeScript or `allowed_hosts` for Python.